A support team lead compares two chatbot configurations with a model acting as scorer. The winner writes five paragraphs where the other writes two, and when she reads them, the extra paragraphs say nothing new.

Anthropic's eval-audit-and-sweep skill, from the "Picking the Right Model" workshop in the cwc-workshops repository, lists this in its audit checklist as verbosity bias. The checklist states that LLM judges (models used as graders), when left uncontrolled, reliably prefer longer answers even when the extra length adds nothing. The audit looks for one of two controls: a rubric that tells the judge not to reward length for its own sake, or outputs that are length-normalised. The team lead should read her judge's rubric for such an instruction. If neither control is present, she can add one and rerun the comparison before choosing a configuration.